**Q: Hooks vs skills in Claude Code: what triggers each one?**

Hooks are event-driven, and skills are request-driven. A hook fires when an event happens, such as a file save or a tool call. For example, a hook might run a linter every time Claude saves a file, or validate input before certain tool calls.

A skill activates based on what you are asking. When Claude matches your request to a skill, that skill's instructions join the conversation. To choose between them, ask whether the behavior should start because something happened (a hook) or because of the topic of your request (a skill).